Some film festivals using a subtitle-polishing service pay for Claude from their own accounts, while the vendor covers the rest. The developer keeps a homemade counter of calls per festival, assuming that Anthropic's reports would skip whatever the festivals paid for.

That counter can be replaced with the Usage and Cost Analytics API, which reports usage for each user profile. In Linked billing, part of the Claude Platform OAuth Beta Service, a user profile is the record you create in your organization for a customer, and linking ties the customer's Claude organization to it. The API counts both kinds of traffic: requests that your organization pays for and requests that the customer pays for. The Claude Console counts them the same way.

Call the API from the back end with an Admin API credential, such as an Admin API key, and not with the app's operator service account.